**Hardening our Claude Cowork deployment. I found the egress settings in the admin console but can't find mount controls there. Where is everything?**

Mount controls aren't set in the admin console; you configure them through your organization's MDM tool. A Claude Cowork deployment is hardened with three security controls, and each has its own location:

- Network egress allowlists: admin console, under your organization's Capabilities settings.
- Desktop extension allowlists: admin console, under your organization's Connectors settings.
- Mount controls: your MDM tool.

Two of the three live in the admin console but on different settings pages, and the third sits outside it entirely, in MDM.